**Q: So I get through all the ip-legal setup questions. What happens at the end? Do I get a chance to correct anything?**

You do. The cold-start-interview skill of the ip-legal plugin in anthropics/claude-for-legal tells Claude to close by showing a summary of what it heard, confirming that the practice profile is written, and asking "What did I get wrong?" Claude then offers a test, such as running a proposed mark through clearance or looking at what's coming up on the portfolio register. One more offer depends on your setup: if an IP management system is connected, Claude offers to bulk-load the portfolio register and surface upcoming renewals.